**How do I send a Claude Science result to a colleague? Export the files and email them like before?**

Downloading files and sending them was how sharing worked in the old Claude Science desktop app, which has closed. In the current Claude Science, which runs inside Claude, you share a result by sharing a link to it. There is a second option that depends on your plan: on Team and Enterprise plans, you can also share analyses with teammates. If you and your colleague are teammates on one of those two plans, you can pick between sending a link to the result and sharing the analysis with them.